**Sensitive vs. write-only: two names for one feature?** *My colleague and I disagree. He uses the terms interchangeably when talking about the Anthropic Terraform provider, and I suspect they differ.*

You're right, and the difference is state.

- **Sensitive:** marking a value as sensitive hides it from plan output. Terraform still writes it to state, where configured values are plain text.
- **Write-only:** Terraform sends the value to the API and stores it in neither state nor plans. The secret arguments of `anthropic_beta_vault_credential`, such as `token_wo` and `secret_value_wo`, work this way, and so does a deployment's GitHub repository token.

Someone who reads only plans sees neither kind of value. Someone who can open the state file sees the sensitive one but not the write-only one.